**Decision guide: matching a legal question to Vasara's sources and tools**

The Vasara plugin for Claude searches Lithuanian and EU legal material. The table pairs the kind of source a question needs with the tools whose names point to it. The pairing rests on the names, since Vasara's listing gives no separate tool descriptions.

| The question needs | Tools named for it |
|---|---|
| One decision whose case number is known | `get-court-case-by-case-number` |
| Case law in general or from a particular court | `search-case-law`, `search-specific-court-case-law` |
| Judgments of the ECtHR | `search-echr-judgments` |
| Legislation and legal sources | `search-laws`, `search-legal-acts`, `search-legal-sources` |
| Material from municipalities or organizations | `search-municipalities-documents`, `search-organization-documents`, `search-organization-websites` |
| Instructions for legal research | `get-legal-research-instructions` |

Before choosing, check that the source is within scope. For legislation, Vasara covers Lithuania's national legislation as well as EU regulations and directives. For case law, it covers the Constitutional Court, the Supreme Court, the Supreme Administrative Court, the Court of Justice of the European Union (CJEU) and the European Court of Human Rights (ECtHR).

The listing names four ways of working with this material. A user with a case number can look up the decision. A user with only a subject can search by topic. Someone facing a long document can pull specific passages from it. Someone who wants an official position can check guidance from state authorities and municipalities.